`ic-memo` is a slash command in the private-equity vertical plugin of Anthropic's GitHub repository anthropics/financial-services. Its definition lives in the file `plugins/vertical-plugins/private-equity/commands/ic-memo.md`, and its description reads "Draft an investment committee memo". The repository states that memos and similar drafts are analyst work product meant for review by a qualified professional. According to the repository, nothing in it constitutes investment advice, and its agents do not make investment recommendations.

```
description: Draft an investment committee memo
```